# Deciding Whether to Delete a Plugin or an RBAC Group Through the Claude API

The Claude API's beta organization endpoints can delete both Plugins and RBAC Groups, the groups of Users in a Claude Enterprise tenant. The questions below apply before either call.

**Is the Plugin simply one that your pipeline does not recognize?** Anthropic's API documentation warns against deleting a Plugin only because your pipeline did not create it, since a member or an administrator might have added it in claude.ai. The list from `GET /v1/organizations/plugins` runs newest first and includes Plugins in members' personal plugin marketplaces as well as those in the organization's own. `GET /v1/organizations/plugins/{plugin_id}` retrieves an unfamiliar entry by ID.

**Do you accept a permanent loss?** `DELETE /v1/organizations/plugins/{plugin_id}` permanently removes the Plugin with all of its versions, exactly as an administrator's deletion in claude.ai does. It works on Plugins that belong to the organization or to a member, even a member who has since left.

**Do you want a copy first?** `GET /v1/organizations/plugins/{plugin_id}/versions/{version}/content` downloads one version's `.zip` archive exactly as stored. If the Plugin comes from a member's personal plugin marketplace, the download can be recorded on the Compliance API activity feed.

**If the target is a group, where did it come from?** `DELETE /v1/organizations/rbac_groups/{rbac_group_id}` deletes an RBAC Group. When an identity provider provisioned the group, which gives it source type `"scim"`, the API cannot delete it while a directory is connected.